`BetaDeletedOrganizationWebhookEndpoint` is the object returned by the Claude API's beta Delete Organization Webhook Endpoint method, and it represents a deleted organization webhook endpoint. Its `type` field is always `webhook_endpoint_deleted`. Its `webhook_endpoint_id` field is a string holding the ID of the endpoint that was deleted. The object also has an `id` field with the same value, which is deprecated in favor of `webhook_endpoint_id`.